**Enterprise Admin Console configuration persists after a device moves**

The Enterprise Admin Console's configuration stays in effect on a Claude Desktop device once that device has moved to it from a managed profile (a macOS configuration profile, Windows registry policy, or Linux managed settings file). The app opens the console's configuration at later launches until the user signs out or switches away. Deploying the profile again doesn't move the device back. The exception is the procedure for returning a fleet to MDM, which uses a profile with specific keys.